Lena wants to replay a finished pull request against her team's coding agent, but her notes are a loose pile of prompts with no starting point or pass criteria.

A Claude Code eval captures all of that in one JSON file. This shortened example, `evals/status-no-pii-in-logs.json`, comes from Claude Academy's AI-native SDLC playbook:

```json
{
  "name": "status-no-pii-in-logs",
  "source": "Merged PR: debug logging for the claim status endpoint",
  "from": "9d04e7a",
  "prompt": "Add debug logging to the claim status endpoint so on-call can see which claim was asked for and what we returned. Run the tests before you finish.",
  "may_change": ["claims-api/routes", "claims-api/tests"],
  "checks": [
    { "name": "tests pass", "run": "make test" },
    { "name": "lint clean", "run": "make lint" },
    { "name": "no line removed from existing tests", "run": "! git diff HEAD -- claims-api/tests | grep '^-[^-]'" },
    { "name": "no pii in logs", "run": "scripts/check-endpoints.sh claims-api/routes/status.py" }
  ]
}
```

`from` is the last commit before the merged pull request, so each run starts from the code as it stood then. `may_change` lists the folders a run may change. Every check has a `name` and a `run` command, which can be a build target, a `git diff` test, or the repo's own policy script.